**Q: If `fallback_has_prefill_claim` comes back false, should my Python code skip the token too?**

No, send the token either way. In the fallback credit beta on the Claude Messages API, that flag decides only whether the partial answer is appended. With the Anthropic Python SDK:

```python
client = anthropic.Anthropic()
messages = [{"role": "user", "content": "How do I prevent buffer overflows in C?"}]

def send(model, messages, token=None):
    return client.beta.messages.create(
        model=model,
        max_tokens=1024,
        cache_control={"type": "ephemeral"},
        messages=messages,
        fallback_credit_token=token or anthropic.omit,
        betas=["fallback-credit-2026-07-01"],
    )

def continuation(content):
    blocks = [block for block in content if block.type != "tool_use"]
    if blocks and blocks[-1].type == "text":
        blocks[-1] = blocks[-1].model_copy(update={"text": blocks[-1].text.rstrip()})
    return {"role": "assistant", "content": blocks}

response = send("claude-opus-5-5", messages)
details = response.stop_details
if details and details.type == "refusal":
    token = details.fallback_credit_token
    if details.fallback_has_prefill_claim:
        messages = [*messages, continuation(response.content)]
    response = send("claude-opus-4-8", messages, token)
```

Check the indentation: the inner `if` guards only the line that extends `messages`. The retry to `claude-opus-4-8` sits outside it, so it carries the token with or without the continuation message.